Omar, a mobile developer, uses Claude Code in the terminal on some days and in Claude Desktop on others. He wants the same result in both: shell commands must never see his AWS folder, but they must be able to read his Google Cloud login.

Claude Code's Bash sandbox, which restricts the shell commands Claude runs, takes both choices from `~/.claude/settings.json` on the machine that runs the session, for Desktop and terminal sessions alike.

- To hide a location, he adds a `deny` entry for its path to `sandbox.credentials.files`, such as `~/.aws` or `~/.claude/.credentials.json`.
- To let commands read a location his session hides by default, he adds its exact path, here `~/.config/gcloud`, to `sandbox.filesystem.allowRead`.

If his organization restricts `allowRead` to managed settings, his administrator must add that second entry.